With Mother's Day approaching, a flower delivery company's developer wants to know which tickets are likely to trip up a classifier built on `claude-haiku-5-5` through the Claude API, so that the prompt can be fixed early.

Three scenarios are known places where Claude might misclassify a support ticket:

- **Implicit requests:** the customer states a need indirectly, as in "The roses were supposed to be there by noon."
- **Emotion over intent:** the customer expresses dissatisfaction, and Claude might address the feeling instead of the underlying problem.
- **Multiple issues:** one message raises several matters, and Claude might have difficulty finding the primary concern.

These three are not a complete list, and the florist might have edge cases unique to its business. For each expected case, the developer can consider adding explicit instructions or examples to the prompt that show how Claude should handle it.